**Visual spot-checks for Claude's coordinate output**

A visual spot-check means looking at a sample of Claude's returned boxes or points against the images they describe, to confirm that they land on the intended elements. It is recommended before processing images at scale, because Claude's spatial reasoning, its judgment of positions within an image, has limits. The check pairs with a prompting habit that gives the best accuracy: stating in the prompt exactly which coordinate format is expected, such as `[x1, y1, x2, y2]` in pixels.